**Q: An unlisted subprocessor from a DPA review only gets flagged if the privacy policy names subprocessors in the first place. Is that how the sweep treats it?**

Yes, that flag carries the condition. The policy-monitor skill in Anthropic's claude-for-legal privacy-legal plugin reads signed or approved DPA (data processing agreement) reviews and flags subprocessors not listed in the policy, if the policy names them. It also flags new processing categories, new data locations, and obligations inconsistent with the policy. To do this, the sweep extracts four things from each review: subprocessors added, data locations agreed to, processing purposes covered, and any obligations to data subjects that the DPA terms create.